**Testing egress with the runner unit's settings**

To see what a Claude Code self-hosted runner on a Linux VM can actually reach, test with the same user and restrictions the runner has. On a throwaway VM under the runner egress rule, this command applies the runner unit's settings, including `User=claude` and `NoNewPrivileges=yes`:

```bash
sudo systemd-run --quiet --pipe --wait -p User=claude -p NoNewPrivileges=yes -p CapabilityBoundingSet= -p 'RestrictAddressFamilies=AF_UNIX AF_INET AF_INET6 AF_NETLINK' -p 'SystemCallFilter=~@keyring io_uring_setup io_uring_enter io_uring_register' -p SystemCallErrorNumber=EPERM -p SystemCallArchitectures=native -p TemporaryFileSystem=/run:ro -p PrivateTmp=yes bash -s < egress-check.sh
```

What it launches is the egress check script for the self-hosted Agent Proxy, in public beta, in its second run, following the control run as root.